Choosing where Terraform keeps its state deserves attention once Claude Managed Agents resources are part of the configuration. The backend should offer encryption and restrict who can access it. The reason is how the beta Anthropic provider's resources are recorded: an agent's system prompt, the content of a memory and any skill file supplied inline all end up in state as plain text, so reading the state means reading them.